**When my own tool function throws inside a Claude Managed Agents workflow loop, will the `try` swallow it?**

It won't, because your function runs before the `try` begins. In a loop that follows dynamic workflow runs in Claude Managed Agents (beta), the `try` wraps only the `events.send` call that posts the `user.custom_tool_result`. It absorbs only the SDK's bad-request error, since the server can refuse an answer once it has archived the call's thread. That class is `anthropic.BadRequestError` in Python and `Anthropic.BadRequestError` in TypeScript, where every other error must be rethrown by hand:

```typescript
const result = await callTool(event.name, event.input); // your function
try {
  await client.beta.sessions.events.send(session.id, {
    events: [{
      type: "user.custom_tool_result",
      custom_tool_use_id: event.id,
      content: [{ type: "text", text: result }],
    }],
  });
} catch (error) {
  if (!(error instanceof Anthropic.BadRequestError)) throw error;
  console.log(`Answer to ${event.name} refused: ${error.message}`);
}
```